An FAQ for staff at a mining company is supposed to explain where their Claude allowance comes from. The developer's draft says that each team "shares a pot", and he wants to check that before publishing.

On Claude Enterprise, the limit that applies to a member is the effective spend limit, and the Spend Limits API reports it through `GET /v1/organizations/spend_limits/effective`. A member with no per-user override inherits it from one of three levels, named in the row's `source` field: their group (`rbac_group`, when the organization uses group-based limits), their seat tier (`seat_tier`), or the organization-wide default (`organization`).

The draft is wrong about the pot. A group spend limit is a default applied to each member separately, and every geologist who inherits it is gated against their own spend. There is no pooled group budget for one colleague to drain.